Killing a Claude Code background session doesn't strand its git worktree in a permanently locked state. Claude Code locks that working directory while the session runs, and after the process has exited, the lock becomes eligible for automatic release. A lock you applied by hand through `git worktree lock` is treated differently and is never lifted automatically. The component that makes this distinction is Claude Code's periodic worktree sweep, the same cleanup job that removes aged subagent and background-session worktrees.